**Q: With JWT auth in the Zoom Windows Meeting SDK, I believe I have to join as a "without login" user. Correct? And what do the parameters look like?**

Correct. The Zoom plugin's troubleshooting guide marks `SDK_UT_WITHOUT_LOGIN` as required for JWT auth. You fill a `JoinParam4WithoutLogin` struct, assign it to `joinParam.param.withoutloginuserJoin`, and then call `Join`. Leave `psw` empty if the meeting has no password. In the guide's pattern, `vanityID`, `customer_key` and `webinarToken` are `nullptr`:

```cpp
JoinParam joinParam;
joinParam.userType = SDK_UT_WITHOUT_LOGIN;  // REQUIRED for JWT auth

JoinParam4WithoutLogin withoutLoginParam;
withoutLoginParam.meetingNumber = 1234567890;  // Your meeting number
withoutLoginParam.userName = L"Bot User";
withoutLoginParam.psw = L"meeting_password";  // Empty if no password
withoutLoginParam.vanityID = nullptr;
withoutLoginParam.customer_key = nullptr;
withoutLoginParam.webinarToken = nullptr;
withoutLoginParam.isVideoOff = false;
withoutLoginParam.isAudioOff = false;

joinParam.param.withoutloginuserJoin = withoutLoginParam;
meetingService->Join(joinParam);
```